**Q: Could someone walk me through, in order, what happens from task to final answer when a tool takes minutes and async tools are enabled?**

In a Claude Managed Agents session with async tools (beta, select models), a typical run looks like this:

1. Your app gives the agent a task.
2. The agent starts a script, which is short code that it writes to call its tools.
3. The script calls the slow tool, which runs for minutes.
4. While the tool runs, your app sends another message and the agent replies.
5. The tool returns its result to the script.
6. The script gives its output to the agent.
7. The agent answers your app.

Step 4 is possible because the script, not the agent, waits for the tool's result.